**Who asked, but not for what**

The Activity Feed of the Compliance API can tell you that a member of a Claude Enterprise organization requested a connector in claude.ai, and which member it was, because that person is the actor on the entry. It can't tell you from that entry which connector they wanted. To pick these events out, look for a `request_type` of `enable_connector` on activities named `admin_request_created`.